A raw JSON schema, in the context of structured outputs on Claude Platform, is a schema sent as plain JSON instead of being derived from a type in the developer's programming language. Structured outputs make Claude's response follow the schema supplied in the request. The raw form fits three cases: the schema is stored in a file, it comes from an OpenAPI spec, or code assembles it at runtime.